**Deployment pauses and `ant apply`**

`ant apply`, the `ant` CLI command that syncs Claude API resources with files, counts pausing or unpausing a deployment as an edit made outside those files and refuses to apply. An automatic pause after a failed run counts too. Passing `--force` clears the refusal but leaves the deployment paused, and it overwrites any other outside changes. Check that nobody made other changes first, then use the flag for that apply only.